**We tag requests with the customer's profile ID, yet the usage was charged to us**

*Our worker sends `anthropic-user-profile-id` on each call. It turns out `ANTHROPIC_API_KEY` was also set there.*

The header alone doesn't move the charge. In Linked billing (Claude Platform OAuth beta), a request that goes out with an API key instead of the customer's access token is billed to you, the app's developer, when it has only that header. The result is the same when it has neither the header nor the billing setting.

Add `billing_policy` with `bill_to: "user_profile"` and the `user-profiles-billing-2026-10-01` beta header next to the profile header. A request sent with the key then fails or bills the named customer. Also unset `ANTHROPIC_API_KEY` on that worker.